Managed permission rules, managed hooks and organization MCP tool names were the subject of an enforcement improvement in Claude Code 2.1.299, released October 14, 2026. The release strengthened how these three are enforced against user-installed mods. Mods extend Claude Code through hooks such as `turn.start` and `session.append`.